**Pasted text versus raw connector content in Claude feedback**

Suppose a Claude for Work user copies a paragraph from a Google Drive file straight into a chat with Claude and later rates that chat. The pasted paragraph may end up in the feedback data that goes to Anthropic. Raw content from the Google Drive connector, by contrast, is not included. This distinction governs thumbs up/down feedback in Anthropic's commercial products for all connectors, including local MCP servers and remote MCP servers.